"Every change waits for your approval," says Markifact in its Claude marketplace listing for a Google Ads plugin. The work that the listing describes covers building Search and Performance Max campaigns and responsive search ads, managing budgets, bids, keywords and negatives, and running reports and audits. Markifact attributes these abilities to its Google Ads MCP, meaning its Model Context Protocol integration, which is offered in Claude as the plugin Google Ads by Markifact.